**I want to lift a pause but keep the agent sitting still until I talk to it. What could wake it without me? (Self-hosted Claude Managed Agents.)**

After the unpause, the agent's own sessions wait for a message or for the answer to an open call. Custom tool calls and calls awaiting approval can remain open at `paused`. Three things can start work without either:

* A coordinator, meaning an agent that uses yours as a subagent, can run its work at once.
* Scheduled deployments start sessions again.
* A workflow run that ends, for example at its time limit, can lead the agent to start a turn.

Before unpausing, pause or archive the scheduled deployments that you don't want. Also end each session's workflow runs, and wait until they leave the list of open runs.